**Q: Animations in Claude-generated UIs (Claude Opus 4.6): which tooling do I ask for, and how much motion?**

Borrow the motion guidance from Anthropic's sample `<frontend_aesthetics>` system prompt, a snippet that steers frontend design away from generic output:

```text
- Motion: Use animations for effects and micro-interactions. Prioritize CSS-only
solutions for HTML. Use Motion library for React when available. Focus on high-impact
moments: one well-orchestrated page load with staggered reveals (animation-delay)
creates more delight than scattered micro-interactions.
```

Tooling depends on the stack. An HTML page should lean on CSS alone first, while a React project should use the Motion library if it is available. As for quantity, the prompt concentrates effort on moments that matter. A single carefully sequenced page load, with elements appearing in turn through `animation-delay`, is rated above many small effects sprinkled around the interface.